A parent building a desk pet on a board with no set clock wants it to show the local time and greet its owner by name, without typing either into the firmware. The Hardware Buddy BLE Protocol of the Claude desktop apps supplies both as one-shot messages on connect. The first is a time sync, an array holding epoch seconds followed by the timezone offset in seconds:

```json
{ "time": [1775731234, -25200] }
```

The second carries the owner name, which is the user's first name from their account:

```json
{ "cmd": "owner", "name": "Felix" }
```

Because these arrive once on connect, the pet should keep both values. The owner message has a `cmd` field, so the desktop expects an acknowledgment, `{"ack":"owner","ok":true}`.